**Edits that persist from one tool call to the next**

When a developer tests a Model Context Protocol (MCP) server and modifies a document with an edit tool such as `edit_document`, the change is still there when the next tool is called. The server's state is not reset between calls. This persistence is a behavior of the MCP Inspector, the debugging tool that the Python MCP SDK provides in the browser.